**I've run paid search for years. Am I right that the `microsoft-ads` part of Markifact's Claude plugin is just a reporting tool?**

No, reporting is only one of its listed uses. The `microsoft-ads` component of the Microsoft Ads by Markifact plugin is for working with Microsoft Advertising (Bing Ads) through Markifact. Besides Microsoft Ads reports, Markifact's description in the Claude marketplace says to use it for account audits, search terms and negatives, keyword research, Google Ads imports and recommendations. An advertiser who wants to review search terms and negatives, or import from Google Ads, would use this same component.